# Troubleshooting: List Workspaces For Service Account (Claude API)

This entry covers `GET /v1/organizations/service_accounts/{service_account_id}/workspaces`, which reports the workspaces that a service account is a member of.

**The request made with an Admin API key is not accepted.**
Admin API keys are not a valid credential for this endpoint. Authenticate with an OAuth access token that has the `org:admin` scope. Run `ant auth login --scope org:admin`, or obtain the token through a workload identity federation rule.

**The list is empty, although the service account used to have workspaces.**
Check whether the service account has been archived. Memberships are reported only while the account is active, and a request for an archived account that carries no `page` cursor yields an empty list.

**A follow-up page fails with a 400 invalid-request error.**
The `page` query parameter holds a cursor copied from an earlier response's `next_page`. That cursor has to match an active membership, and the API answers with a 400 when it does not. Three events break the match:

- The membership is removed.
- The workspace is deleted.
- The service account is archived.

To recover, drop the `page` parameter and begin again from the first page. If archiving was the cause, that fresh request returns the empty list described above.

**A request with `limit=1` returned two entries.**
This is expected on the first page. A service account with no explicit default-workspace membership gets an implicit one, marked `implicit: true`. With a page size of 1, the first page can hold that implicit entry and one explicit membership together, which lets the API derive a pagination cursor.